Setup for the Building blocks code-along in Anthropic's `anthropics/cwc-workshops` repository is done once and requires Python 3.10 or newer:

```bash
git clone https://github.com/anthropics/cwc-workshops
cd cwc-workshops/building-blocks
python3 -m venv .venv && source .venv/bin/activate
pip install -r requirements.txt
export ANTHROPIC_API_KEY=<your workshop key>
python check.py
```

These commands clone the repository, create and activate a virtual environment, install the dependencies and export the API key. The last one runs `check.py`, which should print three lines starting with `ok`. When something is wrong, it says what to do.